The loud gate of the ip-legal takedown skill in anthropics/claude-for-legal, a warning displayed before a DMCA takedown notice goes out, says that people have been sued, and have lost, for bad-faith takedowns. It cites three cases alongside that claim: *Lenz v. Universal*, 801 F.3d 1126 (9th Cir. 2015); *Online Policy Group v. Diebold*, 337 F. Supp. 2d 1195 (N.D. Cal. 2004); and *Stephens v. Clash*, 796 F.3d 281 (3d Cir. 2015).